**Linked billing on Claude Platform OAuth: what can I do with the app after I build it? Looking for the short version of the lifecycle.**

For an app that uses Linked billing, three kinds of steps are open to you as the developer. You can add test users, you can publish the app, and you can change it or delete it.

Bear in mind the status of the service while you plan those steps. Claude Platform OAuth is a Beta Service, meaning prerelease software, so its endpoints, parameters, and behavior can change during the beta. It might not be suitable for production use, which is worth weighing before you publish.